**Message Batches API or message threads with resumption: any catches?**

Yes, both are special cases. Resumable Messages (beta, header `resumption-2026-10-08`), the Claude Platform feature that continues an unfinished turn with a resumption token, has separate rules for message threads and for the Message Batches API. Check those rules before you carry over logic from plain requests.

Threads show how the handling differs. When a turn has no usable token, send the full conversation in a new create request, unless you only add a `user` message. If that request returns `thread_not_found`, send the full conversation in a new create request then too. A continue request from a paused response with no token and empty `messages` fails with a 400 error and the code `resumption_token_required`. Errors with a `thread_` code have their own fixes, separate from the `resumption_` codes.